An engineer without any CAD backend can still write a variant manifest by hand, listing the design variants to be studied. Because of that option, losing access to Autodesk Fusion stops only design-space-explore, the skill that generates variants inside Fusion. The skill that reads the manifest, `trade-study-report` in Anthropic's Claude for Manufacturing plugin, is not affected and accepts the hand-authored version under its own contract.